Partway through handling a request like `tools/call`, a Model Context Protocol (MCP) server may find that it needs something from the user. In protocol version 2026-07-28 it puts its questions in the response to that request. Each question is an `elicitation/create` request, and one or more of them travel in the `inputRequests` field of a result called `InputRequiredResult`. The client then gathers the input and retries the original request. This is how elicitation, the feature for asking users for information, operates, and the pattern is named Multi Round-Trip Requests (MRTR).